An engineering manager volunteers to get Claude running in the company's Slack. She types `@Claude connect` expecting a code to paste into the Claude console, and receives this reply instead: "Only Slack workspace admins (or Enterprise Grid org admins) can link this workspace to a Claude organization…"

Claude Tag setup links a Slack workspace to a Claude organization with a pairing code, and that code is issued only to certain Slack roles. The person who sends `@Claude connect` has to be a Slack workspace admin or an Enterprise Grid org admin. Anyone else gets the message she saw.

She is a regular member of the workspace, so the fix is to find someone who holds one of those two Slack roles and have that person send the command:

```
@Claude connect
```